**Prefix check exemptions: serialization and `cache_control`**

The prefix check, which the Claude API runs on thinking blocks sent back to models with preserved thinking such as Claude Sonnet 5.6, disregards two kinds of difference within `system`, `tools`, and messages. JSON formatting and key order are ignored, since the comparison is on parsed JSON and not on its text. `cache_control` markers are ignored too: they indicate where to cache and aren't content that Claude reads. Altering the content itself, even one word of a tool description, does count.